**Q: The Cookbook moderation example is all about ads. How much would I need to rewrite for a different kind of content?**

You supply new data files and leave the pipeline code alone. In the Claude Cookbook guide "Content policy enforcement with Claude", a domain consists of three files:

- `schema.json`, the extraction schema for the typed fields pulled from content
- `context.json`, the schema for context keys, such as `state` in the ad domain
- `policies.md`, the written policy in plain English

Nothing else in the pipeline is specific to advertising. The notebook's Python `load_domain(name)` helper reads those files from the domain's folder under `data/`, and it also loads labeled samples from `samples.jsonl`, which are used to measure accuracy. The same compile, extract and evaluate functions then run on the new domain.